**Decision guide: which `build-mcp-app` reference file answers the problem?**

The `build-mcp-app` skill, part of the `mcp-server-dev` plugin in anthropics/claude-plugins-official, helps add widgets (interactive UI rendered inline in chat) to an MCP server. Four common situations each lead to one of its reference files.

**The widget shows up as a blank rectangle.** Open the iframe's own devtools console, because CSP (Content Security Policy) violations leave no error in the main console. Then read `references/iframe-sandbox.md`. Besides CSP and sandbox constraints, it is the place for questions about inlining the bundle, handling images and matching the host's theme.

**A tool returns a lot of data, or the widget needs large assets.** Hosts cap the size of tool results. `references/payload-budgeting.md` covers those caps, the prune-then-truncate approach, and fetching heavy assets through `callServerTool`. A helper tool that exists only for the widget, such as a geometry or image fetcher, can be hidden from Claude's tool list with `visibility: ["app"]` in the tool's `_meta.ui`.

**The server needs protection from abuse.** Turn to `references/abuse-protection.md`, whose four topics are Anthropic egress CIDRs (IP address ranges), tiered rate limiting, the `trust proxy` setting and response caching.

**The app is about to be submitted to the connector directory.** `references/directory-checklist.md` is the pre-flight checklist for that step. According to the skill's main instructions, submission requires OAuth or authless (`none`) access, tool `annotations` and 3–5 PNG screenshots. A static bearer token is for private deployment only and blocks listing.